Every assumption behind a project idea gets pulled out, labeled biological or technical, and given a risk score from 1 to 5 along with a time to test. High-risk late-reading assumptions are singled out, go/no-go experiments are designed and mitigations are planned. In about 3-5 days this yields a 2-page Risk Assessment Matrix, a full assumption table, mitigation plans for the top 3 high-risk assumptions, experiment designs and a timeline revised with decision points. Anthropic's Bio-Research plugin calls this Phase 3 (Risk Analysis, Skill 2) of its scientific-problem-selection workflow.